The `cold-start-interview` skill of the `legal-builder-hub` plugin (anthropics/claude-for-legal) saves its Part 0 answers, the user's role and the connector check, in the plugin config under two headings:

```markdown
## Who's using this
## Available integrations
```

The role recorded under the first heading is called the Role signal. Plugins installed afterward can read it there rather than ask again, and skills that have a non-lawyer mode take the role from it. The `recommend` and `qa` outputs are also structured for non-lawyer readers when that is appropriate.